Someone writing integration guides for a ski-resort booking platform needs to show partners, who code in many languages, how to detect that the Claude API's monthly spend cap was reached. The draft tells them to compare message text by hand.

Each Claude API error code has its own class or constant in the latest SDKs, named after the code. For `enforced_spend_limit_reached`, the names are:

| SDK | Class or constant |
|---|---|
| Python | `anthropic.EnforcedSpendLimitReachedError` |
| TypeScript | `Anthropic.EnforcedSpendLimitReachedError` |
| Ruby | `Anthropic::EnforcedSpendLimitReachedError` |
| Java | `com.anthropic.models.EnforcedSpendLimitReachedException` |
| PHP | `Anthropic\EnforcedSpendLimitReachedException` |
| C# | `Anthropic.Models.AnthropicEnforcedSpendLimitReachedException` |
| Go | `anthropic.ErrorCodeEnforcedSpendLimitReached` |
| Rust | `ErrorCode::EnforcedSpendLimitReached` |

The guide should tell partners to place this branch before a general 429 branch, since the Messages API returns the code with a 429. Classes for other codes might sit in other namespaces than the ones shown here.